**What happens if my code sends another action to a browser toolset I've already closed?**

The SDK raises `ToolsetUsageError`. In the beta browser toolset of the Python and TypeScript SDKs, a call after `close` is one of the triggers for that error, along with a configuration error and a misuse of the SDK during a call. An exception from your driver's `_browser_state` (TypeScript: `browserState`) method triggers it too. Claude never sees the error, and the run stops. Neither the tool runner, which runs the agentic loop for you, nor `tool_result` (TypeScript: `toolResult`), which answers a call in a hand-written loop, catches it. It surfaces in whichever code of yours called them, so handle it there.